To give advanced cyber capabilities to only the right API users, an organization admin puts just those people in one workspace, either new or existing but never the default workspace. On the Programs page, the admin opens the card for the approved tier, for example "Defense Access," finds the workspace in the **Workspaces** table, and turns on its **Access** switch. That sequence assigns Anthropic's Cyber Verification Program (CVP) to a workspace in Claude Console.